Signalling an SDK condition in new code for the `anthropic` Ruby gem starts with choosing one of the error classes that already exist; a new type, a bare `StandardError` or a bare `RuntimeError` is not the expected route. When another exception is being wrapped, it is preserved as `cause`. Turning an HTTP status into an exception class is left to the `APIStatusError.for` factory. Contributors find these instructions in the CLAUDE.md of the anthropic-sdk-ruby repository.